**Q: Cleaning up my virtualenv after the Anthropic SDK major upgrade. Anything left over that I should uninstall?**

Look for `httpx-aiohttp`. That package is dropped as part of moving the `anthropic` Python SDK from 0.x to 1.x, the release line in which the HTTP layer switched from `httpx` to its maintained fork `httpx2`. If it is present in your environment, remove it:

```bash
pip uninstall httpx-aiohttp
```

Take it out of the dependency manifest too, whether that is `pyproject.toml`, a `requirements*.txt` file or a `Pipfile`, and regenerate the lockfile. To confirm that the environment holds the packages 1.x needs, run this check:

```bash
python -c "import anthropic, httpx2; print(anthropic.__version__)"
```